After rewording an agent's system prompt file, you may want the exact differences against the Claude API resource without applying them. The `ant` CLI (1.30.0 or later) can print the same detail you get by answering `d` at the approval prompt of `ant apply`: per-field diffs for updates, and the fields of anything new. The run ends there and leaves everything as it was. The flag that gives this preview is `--dry-run`.

```bash
ant apply . --dry-run
```